**Listing external key configs with a gcloud access token**

Running `gcloud auth application-default print-access-token` produces an access token that the command below sends as its bearer credential to list an organization's external key configs. The project comes from the `ANTHROPIC_GOOGLE_CLOUD_PROJECT` environment variable and is embedded in the URL. This request is the Google Cloud (Anthropic managed) version of List External Keys, a beta endpoint of the Claude API.

```bash
curl https://claude.googleapis.com/v1/projects/$ANTHROPIC_GOOGLE_CLOUD_PROJECT/locations/global/claudeOrganization/invoke/v1/organizations/external_keys \
    -H 'anthropic-version: 2026-10-21' \
    -H "Authorization: Bearer $(gcloud auth application-default print-access-token)"
```